# The Streamable HTTP transport in MCP

Model Context Protocol (MCP) clients and servers exchange JSON-RPC messages, and a transport defines how those messages travel. Streamable HTTP arrived in protocol version 2025-03-26, where it replaced the HTTP+SSE transport of version 2024-11-05. Revision 2026-07-28 then changed how it behaves. Among those changes were the removal of the GET stream endpoint and the removal of protocol-level sessions, and clients must make sure they handle backwards compatibility correctly. The rest of this passage describes revision 2026-07-28.

A Streamable HTTP server is an independent process that can handle multiple client connections. It must provide a single HTTP endpoint path that supports POST. That path is called the MCP endpoint, and it can be a URL such as `https://example.com/mcp`.

Everything a client says to the server goes to that one path. Each JSON-RPC message must be a new HTTP POST, and the body must contain a single request or a single notification. Three calls to `tools/call` therefore mean three POSTs. A client must not send JSON-RPC responses.

The server has two permitted ways to answer a request. It can reply with `Content-Type: application/json`, in which case the body is one JSON object. It can instead reply with `Content-Type: text/event-stream`, which opens a Server-Sent Events (SSE) stream scoped to that request. The server must use one of these two forms, and the client must support both of them.